**People keep saying "agentic". I go back and forth with Claude in a chat all day, so I figure I'm already doing that?**

In the sense used by Claude Academy's AI Fluency for Scientists course (beta), you aren't yet. In a chat you direct every step, which means the AI saves you time only while you are there. Working agentically means handing over a whole workflow and knowing whether you can trust the result. The course section "Learn to work agentically" teaches both parts. You finish it with two things: a tested skill that does part of your work the way you would, and an agent that reports on your field every week.